The **Connectors** list on an OAuth app's **Settings** tab in the Claude Console is the entry point to each connector's test page for sign-up from your connector, a beta feature. Deploy to the authorization server that your listing uses before opening the page. Then choose by account: **Test sign-in** on the connector's row suits the account you use in the Console, while **Copy test link** in the row's menu gives a link to open as another account.